**Keeping two processes from overwriting each other's agent edits**

Two processes can edit the same Claude Managed Agents agent at about the same time. To avoid silently replacing the other process's work, tell the API which state your edit starts from. When a concurrent update has landed, yours is then rejected, so code that edits shared agents should expect that outcome. In the Anthropic Python SDK you state the starting point by passing the agent's current version as `version` to `client.beta.agents.update`, a method in the `beta` namespace.

```python
# client is an Anthropic() client; agent is the agent object you last read
client.beta.agents.update(
    agent.id,
    version=agent.version,
    system="You navigate GitHub repositories. Be terse.",
)
```